**Fallbacks were configured, yet the request was still declined**

Listing `claude-opus-4-8` as a fallback for `claude-fable-5-2` does not guarantee an answer, because the second model can also decline. In the Anthropic Python SDK, code that uses the Claude API's beta `fallbacks` parameter recognizes this outcome by reading `stop_reason` on the final response. If it equals `"refusal"`, no model in the chain served the request, and `stop_details` carries structured information about the decline.

```python
if response.stop_reason == "refusal" and response.stop_details:
    print(f"Category: {response.stop_details.category}")
    print(f"Explanation: {response.stop_details.explanation}")
```